Picture a bug that puts customer B's workspace ID on a request meant for customer A, in a product with one Claude Platform workspace per customer. On Claude Models on Google Cloud (Anthropic managed), separation rests on the application supplying the right ID, so this bug breaks it. On Claude Platform on AWS, the calling principal can be confined to customer A's workspace by an IAM (identity and access management) policy, which denies access to the other workspace. Those AWS policies don't cover everything: Claude Console sessions are organization-wide, and IAM checks are bypassed on some Console pages.